# What the `Beta` prefix signals in Claude API Java code

A class name in the Claude API Java SDK often reveals which client path a request belongs to. The SDK has two message paths. `client.messages()` works with types from `com.anthropic.models.messages`, and `client.beta().messages()` works with types from `com.anthropic.models.beta.messages`. Context editing, the MCP connector and task budgets go through the beta path. User profiles, Agent Skills, cache diagnostics, generated files, the memory tool, programmatic tool calling, strict tool use, tool search and web search go through the non-beta path.

The beta features carry the prefix in their types. Context editing is configured with `.contextManagement(BetaContextManagementConfig.builder()...)`, and its edit strategy is either a `BetaClearToolUses20250919Edit` or a `BetaClearThinking20251015Edit`. A task budget nests one prefixed builder inside another:

```java
.outputConfig(BetaOutputConfig.builder().taskBudget(BetaTokenTaskBudget.builder()...))
```

The memory tool shows the opposite case. Its class has no prefix, is imported from `com.anthropic.models.messages`, and is attached on the non-beta path:

```java
.addTool(MemoryTool20250818.builder().build())
```

A prefix can also mark a difference in members. `BetaToolUseBlock` offers `.input(MyInput.class)` for reading the input of a tool call. The unprefixed `ToolUseBlock` and `ServerToolUseBlock` have no `.input()` method at all, so code calls `._input().convert(Map.class)` or `._input().convert(MyInput.class)`. For that conversion, `MyInput` must be a record or have `@JsonProperty` on its fields.

One name gives no such hint. Both packages define `MessageCreateParams` under the same name, so the import line decides which one a file uses, and it has to match the client path being called.